**Sorting members by a usage metric**

Claude Enterprise user activity is sorted by `email_address` by default, but it can be ranked by usage, for instance `chat_metrics.message_count` or `claude_code_metrics.core_metrics.commit_count`. Selected fields under `cowork_metrics`, `design_metrics` and `office_metrics` (excel, outlook, powerpoint, word) qualify too, along with `web_search_count`, `last_activity_date` in `starting_date` requests, and `chat_cowork_unified_metrics` values where Chat and Cowork unified is available. A field outside the supported list gets a 400 response. The chosen field goes in `order_by` on List User Activity, the Claude API's beta endpoint `GET /v1/organizations/analytics/users`, called with a `read:analytics` key.